**Working with several Anthropic organizations and one EFS bucket**

An admin with access to more than one Anthropic organization can bind a bucket to the wrong one, and the result should be treated as permanent. Before using a customer-owned Amazon S3 bucket with Enterprise Frontier Safeguards (beta), check which organization you're signed in to, or which one owns your key or token. It must be the one whose workspaces will use the bucket. The binding happens when you select the bucket for a workspace in the Claude Console. In the Admin API, the first successful attach creates the tie, covering the bucket, its name, its KMS key, and its IAM roles.